Full transcript, `usage`, cost and grade are the four items every case in a Claude eval's results has to carry. All four must originate in a single model call. The requirement is independent of file layout, so a team can keep a results format it already likes as long as each case meets it.